Project tags (beta) are labels on claude.ai projects that Claude Enterprise reports use to group usage and cost. They fit four situations. You need to charge Claude spend back to a cost center, a client-matter number or another code. You want one total for a group of projects. Your codes live in another system, and claude.ai should match it. Or you have too many projects to tag by hand in claude.ai.